Suppose a user wants to send a correction while a Claude Managed Agents agent has a tool call in progress. An agent can read messages and continue its work during tool calls when the session was created in the mode that allows it. That mode is off unless requested and cannot be turned on for an existing session. It comes with one caution: the way the client answers calls is different. New sessions request it with `async_tools: { type: "enabled" }`.